Removing everything stored in Claude Academy doesn't require closing the Claude account behind it. A learner can permanently wipe enrollments, progress, activity, quiz attempts, and completion badges, with the consequence that badge links already shared will no longer work. Data on Skilljar, where Anthropic's old course site runs, is untouched. The path is the avatar in the top right, then Settings, then "Delete your Academy data".